Branches move, and a publishing house's deploy script wants to test one exact commit of its public GitHub plugin repository before the content reaches Claude Enterprise. The script currently prints seven-character short hashes.

The Plugins API endpoint `validate_repository` takes a JSON body with two fields. `repository_url` is required and is the `https://` URL of a public repository on github.com. `ref` is optional and is either a branch name or a full 40-character commit SHA, so the script must supply the whole hash. In the Python SDK:

```python
import anthropic

client = anthropic.Anthropic()

report = client.organization.plugin_marketplaces.validate_repository(
    repository_url="https://github.com/example-org/claude-plugins",
    ref="9fceb02d0ae598e95dc970b74767f19372d61af8",
)
print(report.valid)
```

A branch works the same way, as in `ref="release-candidate"`. With `ref` omitted or `null`, validation uses the branch that a synchronization would read, which is usually the repository's default branch. The Enterprise Admin API key needs `read:plugins` or `write:plugins`.